**Worked example: scripting Claude Code in headless mode**

A developer wants Claude Code to run from her own shell scripts, with her own logic before and after each call. That requirement points to headless mode (also called non-interactive mode), which is the choice when a job needs your environment. The `-p` flag, short for `--print`, makes Claude Code a one-shot command with no interactive UI that reads standard in and writes standard out.

**Step 1: get data instead of prose.** Her first script needs a list of function names. She pairs `--output-format json` with `--json-schema`, which constrains Claude's output to match the schema:

```bash
claude -p "Extract the exported function names from src/core/style.js" \
  --output-format json \
  --json-schema '{"type":"object","properties":{"functions":{"type":"array","items":{"type":"string"}}},"required":["functions"]}' \
 | jq '.structured_output.functions'
```

The object that matches the schema arrives in the `structured_output` field of the JSON response. The `jq` filter reaches into that field and returns a clean array, which she can pipe into a database or another script.

**Step 2: split a larger job in two.** Her second job has a planning pass and an execution pass. The planning script saves the JSON output to a file:

```bash
claude -p "Plan a cleanup of src/core/style.js" \
  --output-format json > /tmp/plan.json
```

That JSON includes a `session_id`, the identifier of the session that just ran. A separate script reads it later and resumes the session:

```bash
claude --resume "$(jq -r .session_id /tmp/plan.json)"
```

The resumed session has the full context of the first pass, so the plan is available when the second pass carries it out, and the two steps never have to be crammed into one command.